A QA tester named Hana keeps seeing the user dashboard crash with a TypeError. She has filed the report in GitLab, but she doesn't know which line is at fault, and her usual routine is to ping developers until one picks it up.

With Claude Code GitLab CI/CD (in beta, maintained by GitLab), which runs Claude Code as a job in the project's pipeline, she can request the fix in a comment. Either an issue or a merge request (MR) works as the place to post it:

```text
@claude fix the TypeError in the user dashboard component
```

Claude finds the bug, implements a fix, and then either updates the branch or opens a new MR. Comments trigger the job only if the project has set up optional mention-driven triggers, meaning a comment webhook plus a listener that calls the pipeline trigger API on `@claude`.